**Recognizing that an invite deletion worked**

HTTP status 200 together with a body such as the following shows that a Claude API request to delete a pending organization invite succeeded:

```json
{"id": "invite_015gWxCN9Hfg2QhZwTK7Mdeu", "invite_id": "invite_015gWxCN9Hfg2QhZwTK7Mdeu", "type": "invite_deleted"}
```

Read the ID from `invite_id`, because `id` is deprecated. This result comes from `DELETE /v1/organizations/invites/{invite_id}`, the beta organization endpoint named Delete Invite.